**Worktree sessions and the local base branch**

Worktree sessions in Claude Desktop's Code used to update the local base branch in the background, and the checkout's files along with it. Version v6.6395.0 (2026-11-17) stopped those background updates. Bringing that branch up to date is now a step the developer takes with Git:

```bash
git pull
```